**Refusal-zeros and capability-zeros**

Refusal-zeros are eval attempts that scored 0 because the model declined on safety grounds, and capability-zeros are attempts that scored 0 because the model failed the task. A hill-climbing loop on a Claude-powered app reports the two separately, since a safety refusal is not a capability failure. An attempt killed by the harness is neither kind. Keeping them apart requires recording a class for every failed attempt, chosen from four: refusal, harness-or-serving error, timeout, or genuine failure. Averaging all of these into one score is the mistake to avoid.